An engineer at a solar installer is updating the connection between Claude and the scheduling system. Two of the three downloaded pieces passed their authenticity check, and she wonders whether that is good enough. It isn't. A Claude Enterprise MCP tunnel release consists of the Helm chart, the `tunnel-gateway` image and the `tunnel-client` image, and all three must pass signature and provenance verification with cosign 3 or later.

With fewer than three verified, the release must not be deployed. She leaves her files unchanged and looks up the fix in the troubleshooting guidance for failed verification. Once all three pass, she deploys by exactly the `sha256:` digests that were verified. If her company pulls from a private registry, she copies the release to that registry.